**`response.usage.cache_creation_input_tokens`: tokens written to the cache**

`response.usage.cache_creation_input_tokens` gives the number of tokens that a Claude API request wrote to the prompt cache. These tokens are more expensive than ordinary uncached input, at about 1.25x the cost. In the TypeScript SDK the value is read from the response of `client.messages.create`:

```typescript
console.log(response.usage.cache_creation_input_tokens); // written to cache, ~1.25x cost
```